Running a long research agent, Beatriz suspected that old tool results were being cleared from the conversation. She tried to confirm it by comparing token counts between turns in a spreadsheet.

A beta Messages API (`POST /v1/messages`) response reports this in its `context_management` field, a `BetaContextManagementResponse` or null. It gives information about the context management strategies applied during the request. Inside, `applied_edits` lists the edits that were applied:

```json
{
  "applied_edits": [
    {"type": "clear_tool_uses_20250919", "cleared_input_tokens": 5200, "cleared_tool_uses": 4}
  ]
}
```

An edit of type `clear_thinking_20251015` reports `cleared_input_tokens` and `cleared_thinking_turns` instead. Beatriz can log `context_management` for every response and retire the spreadsheet, provided her code checks for null before reading `applied_edits`.